A store's `mount_path` tells a self-hosted Claude Managed Agents worker (beta) where to download that memory store after claiming a work item whose session has stores attached. Java and PHP spell it `mountPath`, while C# and Go use `MountPath`. The location is a directory under `/mnt/memory/`, identical to the one a cloud session would use. The agent learns about it from the session's system prompt, which describes the directory. A store called "User Preferences", for instance, is placed at `/mnt/memory/user-preferences/`.